Input token use for advice tends to climb as a Claude Managed Agents (beta) session gets longer. The cause is what the platform sends: every time the primary thread asks its advisor model for guidance, that model receives the thread's conversation up to that point. This is how advisor consultations work, and it explains why the later ones in a lengthy session consume more input tokens.